**A Zoom meeting's host and participants in one request**

Who hosted a Zoom meeting and when each participant joined and left can come back in a single GraphQL call:

```graphql
query GetMeetingDetails($meetingId: ID!) {
  meeting(id: $meetingId) {
    id
    topic
    type
    startTime
    duration
    host {
      id
      firstName
      lastName
      email
    }
    participants {
      edges {
        node {
          id
          name
          email
          joinTime
          leaveTime
        }
      }
    }
  }
}
```

To list a user's meetings instead, with `topic`, `startTime`, `duration`, `timezone` and `joinUrl`, place `meetings(first: 50)` inside `user(id: $userId)`. The partner-built Zoom plugin in Anthropic's knowledge-work-plugins repository shows both patterns for the beta Zoom GraphQL API.